Shortly after a Claude model launches, a Java developer may search the `Model` class of the Anthropic Java SDK and find no constant for it. The gap is expected, because typed `Model.*` constants trail behind launches. Nothing blocks the Claude API request, though: `MessageCreateParams.builder()` accepts any model id as a string through its `.model(String)` overload, as in this request for Claude Opus 5.6.

```java
MessageCreateParams params = MessageCreateParams.builder()
    .model("claude-opus-5-6") // string id, no constant needed
    .maxTokens(16000L)
    .addUserMessage("What is a leap year?")
    .build();
```